Suggested replies in an email client are useless if they appear after the user has already typed an answer. The developer wants to know which Claude model responds soonest and hopes for a number in milliseconds.

Claude Platform publishes comparative latency, a ranking relative to the current lineup and not a measured time. Claude Haiku 5.5 is rated Fastest. Claude Sonnet 5.6 is rated Fast. Claude Opus 5.6 and Claude Fable 5.2 are both rated Moderate.

For reply suggestions, the ranking points to Claude Haiku 5.5 first and Claude Sonnet 5.6 next. Actual latency depends on three things besides the model: prompt length, output length, and thinking effort. The developer can influence all three by trimming long email threads, asking for brief suggestions, and adjusting the effort parameter, then timing real requests from the app.